# Decision guide: should a Claude Code self-hosted runner register directly with Anthropic?

The starting answer is no. Keep runners registering through the self-hosted Agent Proxy where you can.

**What changes with direct registration.** The runner's registration and its own calls to Anthropic bypass the Agent Proxy. Sessions keep going through the proxy, but they are given tokens that also work without it.

**Why that matters.** A directly registered runner needs direct access to the Anthropic API. For as long as that access is open, sessions can reach the Anthropic API without passing through the proxy. If you block GitHub hosts at the proxy, check the limits of those blocks too.

**Questions that justify it.** A yes to any of these is a case where direct registration is needed:

1. Do you strip the `Authorization` header?
2. Is the runner itself unable to reach the proxy, or does only a wrapper script trust the proxy's certificate authorities (CAs)?
3. Does a wrapper script, lifecycle hook, or service verify, decode, or exchange the session token, check its format, or send it to the Anthropic API directly?
4. Do sessions start a runner of their own?

These are examples of need rather than a closed list. Without such a need, the runner stays on the default.

**An error that can point to question 1.** The proxy may answer with a 403 that reads `proxy refused: with no live session, this credential carries only its own calls`. This message is not always a reason to change modes. First find out whether the session has ended. Register the runner directly if the runner sent the refused request and you strip the `Authorization` header.